**Post-incident review: a morning without Azure Key Vault**

*Background.* Our Claude Platform workspace uses a customer-managed key (CMEK), an encryption key that we hold in Azure Key Vault and that Anthropic uses to encrypt our data. Access came through Enterprise Frontier Safeguards, which is in beta.

*What happened.* A change on our side made the key management service unreachable. The key itself was never revoked or disabled.

*Why the failure showed up late.* Traffic looked healthy at first. When the key management service can't be reached, requests can go on succeeding for up to an hour before requests to the workspace begin to fail. A revoked or disabled key has the same delay, provided the key has taken effect. We first searched only the most recent deployments and missed the earlier change.

*How we found out.* Our own error logs told us. Anthropic notifies no one about an unreachable key management service. The email we half expected belongs to the other cause: after a revocation or disablement, Anthropic usually writes to the organization members who can manage encryption keys.

*What the error meant.* Messages API calls came back as 503 errors with the code `cmek_key_unreachable`, which points to the service that holds the key. Such requests can be retried, and we resent ours after restoring access to Azure Key Vault.

*Batch jobs.* These needed no resubmission. The Message Batches API retries affected requests itself until the key is available or the batch expires, and we recovered before expiry.

*Data impact.* Everything stored before the incident is unchanged. Records that Anthropic couldn't encrypt during the outage weren't kept.

*Actions.* Alert on `cmek_key_unreachable`, and review the full preceding hour of changes when it fires.